**Questions and answers on Anthropic's Legal Productivity Plugin**

*What is it?* It is a plugin for in-house legal teams in the anthropics/knowledge-work-plugins repository, designed primarily for Cowork and also usable in Claude Code. It helps with legal workflows and does not provide legal advice.

*Which skills does it include?* There are six: `contract-review`, `nda-triage`, `compliance`, `canned-responses`, `legal-risk-assessment` and `meeting-briefing`.

*What happens when sales sends over a non-disclosure agreement (NDA) from a new prospect?* In the plugin's example workflow, counsel runs `/triage-nda` on the document and receives a GREEN, YELLOW or RED classification. A GREEN NDA is approved directly. For the other two colours, counsel addresses the flagged issues.

*What does `/brief daily` contain?* The command gathers overnight contract requests, compliance questions, upcoming deadlines and calendar items needing legal prep into one summary. Its purpose is to let counsel set the day's priorities according to urgency and deadlines.

*Which tools can it reach?* It connects through MCP (Model Context Protocol) servers. Chat tools such as Slack and Teams carry team requests, notifications and triage. Box and Egnyte are examples of cloud storage for playbooks, templates and precedents. Microsoft 365 supplies email, calendar and documents as the office suite, and Atlassian (Jira/Confluence) serves as project tracker for matters and tasks. `CONNECTORS.md` lists every supported integration, among them contract lifecycle management (CLM), customer relationship management (CRM) and e-signature.

*Where are connections set up, and what if one is down?* They are configured in `.mcp.json`. The plugin's README says that it degrades gracefully when a tool is unavailable, pointing out the gaps and suggesting manual checks.